Letting Claude know that a tool call went wrong is done by throwing from the tool's `run` function. With the beta tool helpers of the Anthropic TypeScript SDK, an ordinary `Error` has its message turned into a text content block. The class made for reporting failures to the model is `ToolError`, which must be given either a string or text blocks because the Claude API refuses any other content in an error result. `isValidUrl` below is application code.

```typescript
import { ToolError } from "@anthropic-ai/sdk/resources/beta/messages";

// Inside run
if (!isValidUrl(input.url)) {
  throw new ToolError(`Invalid URL: ${input.url}`);
}
```